**Two repositories, two opinions about extras**

At a climbing gym software company, Claude Sonnet 5.5 adds a day-pass discount and also supplies tests and a short doc in the repository's style. The membership team is pleased. The kiosk team wants only what it requested.

Claude Sonnet 5.5 tends to add tests, documentation, and small supporting files that fit a repository's conventions. It does so at every effort level (the control for how much it thinks), more at higher effort, while the requested change stays close to the ask. Most teams welcome this, so membership changes nothing. The kiosk team adds one system prompt paragraph:

```text
When the work the user asked for is done and checked, stop and report. Don't add features, tests, files, docs, or refactors that weren't asked for. If you think one would help, mention it at the end instead of doing it.
```

At `xhigh` and `max` effort, this paragraph reduces the additions and makes changes smaller overall.